**Q: I paused the corporate-legal setup last week. I figure that rerunning it means answering everything again from the top, doesn't it?**

It doesn't, unless you choose to start over. When `/corporate-legal:cold-start-interview` runs again and finds a paused configuration, the skill in Anthropic's corporate-legal plugin tells Claude to greet you with: "Welcome back. You paused at [section]. Your earlier answers are saved. Pick up where we left off, or start over?" So you are told which section you stopped at and offered both paths. The skill also instructs Claude not to re-ask questions you have already answered.